**Can I keep my MCP servers out of Claude Code's tool memory cap? And could I exempt Bash the same way?**

MCP, yes; Bash, no. On Linux and WSL with Claude Code v2.1.246 or later, `CLAUDE_CODE_TOOL_MEMORY_CGROUP_EXCLUDE` accepts a comma-separated list of process kinds to leave outside the tool memory cap (the limit you size with `CLAUDE_CODE_TOOL_MEMORY_LIMIT`). Kinds include `mcp` and `lsp`:

```bash
export CLAUDE_CODE_TOOL_MEMORY_CGROUP_EXCLUDE=mcp,lsp
```

Two special values exist as well. With `none`, every kind of process is capped. With `all-new`, the cap applies only to Bash, PowerShell, and Monitor tool commands. Those three always remain capped, regardless of what the list contains, so the variable cannot exempt Bash.